Some of the work of letting Claude edit files happens in the prompt, and the rest happens in your own code. In the prompt, you describe the problem clearly and spell out the paths of the files involved. In your application, you copy a file before it is edited, allow a text replacement only where the old text has a single exact match, and test the result once the edit is made. Those five habits are the best practices for implementing the Claude API's text editor tool, `str_replace_based_edit_tool`.